The same Python code for a bakery chain's allergen-free recipe suggester should run in staging and production without edits, yet account identifiers are hard-coded in its client setup.

Environment variables remove them from the code. With Workload Identity Federation and Idira Secure Workload Access (SWA), the workload exchanges a JWT-SVID, a short-lived JWT carrying a SPIFFE ID, for an Anthropic access token. The Anthropic SDK reads these settings:

| Variable | Value |
| --- | --- |
| `ANTHROPIC_FEDERATION_RULE_ID` | The federation rule's ID |
| `ANTHROPIC_ORGANIZATION_ID` | The organization's ID |
| `ANTHROPIC_SERVICE_ACCOUNT_ID` | The Anthropic service account's ID |
| `ANTHROPIC_WORKSPACE_ID` | The workspace's ID |
| `ANTHROPIC_IDENTITY_TOKEN_FILE` | `/run/swa-agent/anthropic/token` |

The last path is the file where spiffe-helper keeps a current JWT-SVID. With all five set, the Python client needs no arguments:

```python
import anthropic

client = anthropic.Anthropic()
```